Helen's dashboard tracks how the operations staff use Claude Desktop. Forty engineers are about to sign in to the organization from their terminals, and she doesn't want their activity mixed into those charts.

By default it would be: with **OTLP endpoint** filled in on the Enterprise Admin Console's **Telemetry & updates** page, signed-in Claude Code terminals also send OpenTelemetry data to that collector. Helen can leave the endpoint in place and exclude the terminals with one environment variable. She goes to **Organization settings > Products > Claude Code**, adds this to the JSON there, and clicks **Save changes**:

```json
{
  "env": {"CLAUDE_CODE_ENABLE_TELEMETRY": "0"}
}
```

The variable has a side effect that she checks first. It also stops export to a collector that a computer's Claude Code managed settings name, so a team relying on such a collector would lose that data as well.